For months, a developer at a market-research firm has maintained glue code that splits a question, calls a cheap agent for each piece and collects the replies. She would prefer a planning agent that hands out the pieces itself, only to the helper she built.

Managed Agents (beta `managed-agents-2026-04-01`) supports this through the `multiagent` block. An orchestrator created with it needs no `tools` argument, because the server supplies `create_agent`, `send_to_agent` and `list_agents`. Listing the worker under `predefined_agents`, with inline agents and workflow runs disabled, keeps all delegation on that worker. The list is snapshotted when the orchestrator is created or updated, so after changing the worker she must update or recreate the orchestrator. In this Python code, `client` is `anthropic.Anthropic()`, `worker` is her existing agent, and the prompt is shortened.

```python
orchestrator = client.beta.agents.create(
    name="search-orchestrator",
    model="claude-fable-5-1",
    multiagent={
        "type": "multiagent_20261001",
        "subagents": {
            "type": "enabled",
            "inline_agents": {"type": "disabled"},
            "predefined_agents": [{"type": "agent", "id": worker.id}],
        },
        "workflows": {"type": "disabled"},
    },
    system=(
        "Break the question into focused sub-questions and delegate "
        "each to a worker via create_agent."
    ),
    betas=["managed-agents-2026-04-01"],
)
```